**I wrote skills for my MCP server. Can users get both in one install?**

Right now I'm picturing two sets of setup instructions, one for the server and one for the skills, and that seems clumsy.

**Answer:** Distribute the server inside a Claude plugin. A plugin bundles your MCP (Model Context Protocol) server with the skills that teach Claude how to use it, so people install both together. The plugin's `.mcp.json` points at the server that you build and host, which is the piece that reaches your product. Plugins are one of three ways for people to add a server to Claude as a connector; the others are entering its URL as a custom connector and adding it from the directory.